**Q: I'm looking at the standard plugin example in Anthropic's plugin-dev plugin. How is the coding-standards skill in it split across files?**

The standard example lives in the plugin-structure skill of the plugin-dev plugin, in the GitHub repository anthropics/claude-plugins-official. It describes a made-up Claude Code plugin called `code-quality`. Its `code-standards` skill has a main file, `skills/code-standards/SKILL.md`, that holds the core rules on style, naming, documentation, error handling and security. At the end, that file sends the reader to `references/style-guide.md` for comprehensive style guides by language.

```
skills/
├── code-standards/
│   ├── SKILL.md
│   └── references/
│       └── style-guide.md
```

The general rules sit in `SKILL.md`, and the longer per-language detail sits in the reference file.